**Q: Can outside events get into a running Claude Code session? Thinking Telegram messages, or a webhook from a service I wrote.**

Use Channels. That is the Claude Code feature for pushing events into a session from an outside origin, and it covers both of your cases. The supported origins are Telegram, Discord, iMessage and your own webhooks, so a message sent in Telegram or a webhook fired by your service can arrive in the Claude Code session as an event. Slack bug reports are handled by a different feature: to route those to pull requests, the best option is Claude Tag, which is available on Team and Enterprise plans.